`stats` is an object on a thread in the sample response of List Session Threads, the endpoint `GET /anthropic/v1/sessions/{session_id}/threads` in the Claude API's beta Managed Agents API on Amazon Bedrock. It reports three time figures in seconds: `active_seconds`, `duration_seconds` and `startup_seconds`. All three are 0 for the idle thread in the sample.

```json
"stats": {
  "active_seconds": 0,
  "duration_seconds": 0,
  "startup_seconds": 0
}
```